**Q: How many servers do I need to set up and maintain to use Claude through Amazon Bedrock?**

None. Amazon Bedrock is serverless, which means there is no infrastructure for you to manage. It is a fully managed service: you reach Anthropic's Claude models, along with foundation models from other leading AI companies, through a single API. Experimenting with Claude, evaluating it for your use case, and deploying generative AI capabilities into your applications on Bedrock do not require you to look after infrastructure for the service.